The business-pulse skill in Anthropic's Small Business plugin sets an order for choosing the single revenue source of a pulse report. The ledger comes first, whichever is connected, and if two are connected it is the one the owner names as source of record. The processor comes next, then the storefront. Anything ranked below the chosen one supplies detail, not totals: channel splits, product splits, settlement timing. The skill's example takes a month-to-date (MTD) total from Xero:

```
Revenue — AUD 43,200 MTD (source: Xero; Shopify used for product mix)
```